**Admin Q&A: what members see of Claude organization plugins**

These answers apply to organization plugin marketplaces on Claude Team and Enterprise plans.

*Where do members find our plugins?* On the Discover tab in Customize > Plugins. Members add "Available to install" plugins from there themselves, while "Installed by default" and "Required" plugins are already in their list.

*A member wants to tweak a plugin we distribute. Can they?* No. Organization-managed plugins aren't editable by members, so that shared tooling doesn't pick up conflicting changes.

*I changed "Default access" and a member sees no difference.* A preference chosen under Install (Organization settings > Plugins & skills, "Inventory" tab, row menu, "Default access") takes effect at each member's next session or plugin refresh.

*On Enterprise, why does someone in a "Not available" group have the plugin?* Another of their groups probably has a more permissive setting. From most to least permissive the ranking is Required, Installed by default, Available to install, Not available. Membership in both a "Not available" group and an "Installed by default" group results in the plugin being installed.

*I uploaded a new ZIP to our manual marketplace, but members have the old version.* Confirm that the plugin name is identical, because the name identifies the plugin. New versions reach members automatically unless the security scan hasn't been passed or a specific version was already chosen. After "Revert to this version," new uploads don't displace the earlier version. Open the version history and select "Make this the current version" on the one you want.

*Can I delete only the faulty version?* No. Single versions can't be deleted, reverting removes nothing, and members who can see the plugin can still read earlier versions' files.